**Worked example: a tool-using agent on Claude Haiku 4.5 fills its window**

Consider an agent built on the Claude API with Claude Haiku 4.5 that inspects screenshots of a web page and calls tools to fix layout bugs. Claude Haiku 4.5 is one of only two models with context awareness, the other being Claude Sonnet 4.5. Context awareness means the API keeps the model informed about its remaining context window.

1. On each request, the API adds the window size to the system prompt without any action from the developer. Both models have 200k tokens, so the tag reads:

```xml
<budget:token_budget>200000</budget:token_budget>
```

2. The agent makes a tool call. Afterward the API inserts a capacity update, which the application itself never sends:

```xml
<system_warning>Token usage: 35000/200000; 165000 remaining</system_warning>
```

3. The 35,000 tokens reported as used include the screenshots, since image tokens count in these budgets.

4. Many tool calls later, suppose the input stands at 190,000 tokens and `max_tokens` is 20,000. The sum, 210,000, is above the window. Claude 4.5 models and newer still accept this request. Should the output actually reach the limit, generation ends with `stop_reason: "model_context_window_exceeded"`.

5. If the history keeps growing until the input alone passes 200,000 tokens, the outcome changes. The API answers with a 400 `invalid_request_error` ("prompt is too long"), as it does on any model.

Steps 4 and 5 call for different handling: the first arrives as a stop reason on an accepted request, and the second arrives as an error.